Any Terraform provider built on the plugin framework can be put through tfcompat's test cases from within its own Go tests, not just the small provider in `internal/toy`. The provider's author adds a `require` and a `replace` pointing to the tfcompat module from anthropics/terraform-provider-anthropic and then works from the example given in `tfcompattest/kit.go`. The piece that makes this possible is `tfcompattest`.